An AWS team choosing among Claude Platform on AWS, Amazon Bedrock and Amazon Bedrock (bedrock-runtime) can compare which models are listed for discounted retries after a refusal. Claude Platform on AWS covers Claude Fable 5.2, Fable 5.1, Fable 5, Opus 5.6, Opus 5.5, Opus 5, Sonnet 5.6 and Sonnet 5.5, with no Mythos model. Claude Mythos 5.1 is listed only on Amazon Bedrock, and Claude Mythos 5.2 is absent from all three. The discount is fallback credit, in beta on the Messages API.